**The `claude-config` repository and Claude Approvals**

A `claude-config` repository in your GitHub organization is a point of control over Claude Approvals, the check that reports who has to approve a pull request. Anyone who can create that repository, or push to the default branch of your config repository, can set the organization's rules. The same people can bypass your repository's own rules with this setting:

```yaml
nested: bypass
```

A security review of a policy should therefore cover who holds those two GitHub abilities.